Staying in scope, following instructions, and turning out professional-grade results are the three qualities at stake when a business team requests a document, a spreadsheet, slides, or a piece of financial analysis. Claude Fable 5 brings all three to these tasks. They fall under enterprise workflows, where Claude Fable 5 represents an improvement over Claude Opus 4.8.